**Q: Which law-student plugin commands cover getting called on in class, memorizing rules, and bar practice?**

Three commands in the capability list handle those jobs. That list is what the cold-start-interview skill of the law-student plugin, in Anthropic's claude-for-legal repository, offers to show after setup.

```
/law-student:cold-call-prep
/law-student:flashcards
/law-student:bar-prep-questions
```

The first prepares you for tomorrow's class by predicting your professor's questions and drilling them. The second makes flashcards by subject with Leitner buckets: it generates cards, drills them, and promotes or demotes them between buckets across sessions. The third gives bar prep questions, either MBE or essay, drawn from your weak-subject list.